Claude Haiku 5.5 is aimed at tasks that run in high volume and are sensitive to latency. Classification, extraction and routing are typical examples. Alongside it in Anthropic's latest lineup is Claude Sonnet 5.6, which is positioned differently: it provides the best combination of speed and intelligence. A developer weighing the two is choosing between a model for fast, repetitive work at scale and a model that balances quickness with capability.